**Once a cloud session is running, is the phone app basically read-only? I assumed I'd need my laptop to actually respond to anything.**

It's fully interactive. Open a Claude Code cloud session in the Claude app for iOS or Android and you can see how far it has gotten, reply to any questions Claude has asked, or redirect it if you want a different approach. You can also hand it ongoing work on a pull request: tell Claude to watch the PR, and it can fix CI failures or address review comments as they come in. All of that happens from the phone.